**Q: I've shipped a few Claude API integrations and usually just forward whatever the user typed. What does running Apple's Foundation Models framework first change about the request?**

It changes the quality of the input. Apple's Foundation Models framework returns typed Swift values from `@Generable` annotations, through what is called guided generation. Anthropic's point, made when it announced its Swift package for the framework on June 8, 2026, is that developers therefore arrive at the Claude API call with clean inputs instead of raw user text. In practice, Apple's on-device model makes a first pass, the framework returns a typed value, and that typed output is what gets passed into the Claude request.